`Credentials`, `Domains` and `Targets`, the beta Claude Tag bundle resources in the Anthropic Go SDK, do not use the same positional ID in every method. `New` and `List` expect `bundleID`. The single-item methods, meaning `Get`, `Delete` and `Update` where one exists, expect only `credentialID`, `domainID` or `targetID` plus a params struct, although their URL paths still contain `{bundle_id}`.

```go
// POST /v1/organizations/claude_tag/bundles/{bundle_id}/domains
client.Beta.Organization.ClaudeTag.Bundles.Domains.New(ctx, bundleID, newParams)

// GET /v1/organizations/claude_tag/bundles/{bundle_id}/domains/{domain_id}
client.Beta.Organization.ClaudeTag.Bundles.Domains.Get(ctx, domainID, getParams)
```